Finding a regulatory gap, naming the change it calls for, and drafting that change are three separate jobs in the regulatory-legal plugin from anthropics/claude-for-legal. The first belongs to gap-surfacer and the second to policy-diff. The third job yields a small, specific, flagged markup of just the policy section concerned, handed to the policy owner to review as a first draft, and it is carried out by the skill named policy-redraft.